**Q: I've shipped software for years. Am I right that Matt Pocock's Skills handles broken code and a degrading architecture with different tools?**

Yes, the Claude marketplace listing for the Matt Pocock's Skills plugin treats them as two separate failure modes of working with AI agents. For non-functional code, the plugin relies on TDD (test-driven development) together with structured debugging loops. For what it calls architectural decay, the remedies are specs, architecture review and codebase design skills. Among the plugin's commands, `/tdd` is the one for test-driven development, `/to-spec` produces a formal spec from a conversation, and `/improve-codebase-architecture` is meant for architecture optimization.